**Worked example: prototyping an account admin panel in Claude Design**

An operations team wants a tool for managing user accounts. Internal tools of this kind, including admin panels and moderation queues, suit Claude Design well, because people can click through the prototype and find out whether the steps work before anyone polishes the screens.

**The prompt.** A good request for a new feature covers the screen, its sections and their behavior:

> "Design an admin panel for managing user accounts: a searchable table with filters for plan type and status, and a detail drawer that shows account history and lets you modify permissions."

If the team wanted a whole flow instead of one screen, the prompt would describe the journey step by step.

**Checking the details.** Claude may not know every fact about the product; real pricing is a typical gap. It may ask a question, or it may make an assumption. The designer goes through the plan types and statuses shown in the filters and compares them with the real ones, since Claude's work should always be reviewed before the design is shared.

**Fixing one element.** Suppose one filter label is wrong. The designer turns on comments, clicks that element, types the correction and leaves "Send to Claude" checked. Claude makes the change and answers in the comment thread.

Commenting is one of three ways to refine a design. The designer could also have edited the artboard (the area holding a single screen) by hand, or asked in the conversation. Claude Design has no Save button, because each change is saved as it is made.